**Pulling only reports, plugins and projects from the activity feed**

Devi maintains a weekly digest for her operations team. Her script downloads everything that happened in the company's Claude organization and then discards most rows, because the team follows only usage reports, plugins and projects.

The Compliance API can do that narrowing itself. `GET /v1/compliance/activities` lists activities for the authenticated tenant, and its `activity_types[]` filter accepts Smart Reports types (`claude_insights_*`), plugin types (`claude_plugin_*`) and Claude project types (`claude_project_*`). Devi names each type she wants:

```http
GET /v1/compliance/activities?activity_types[]=claude_insights_report_triggered&activity_types[]=claude_plugin_created&activity_types[]=claude_project_created
```

A request cannot combine `activity_types[]` with `exclude_activity_types[]`, so she picks one of the two approaches. A page may hold fewer than `limit` activities while `has_more` is `true`, so her script keeps paging until `has_more` is `false`.